Tomás owns a bicycle repair and fleet service shop. His HubSpot contacts mix new prospects with people who have paid him for years. When he asks Claude who to call first, he does not want a longtime client showing up as a fresh prospect.

The lead-triage skill in Anthropic's Small Business plugin has a rule for this. It tells Claude never to include contacts in the `Customer` or `Evangelist` lifecycle stages in the lead list. A lifecycle stage is the value HubSpot stores in a contact's `lifecyclestage` field.

The skill exists to score inbound leads, so it pulls only contacts whose stage is `Lead` or `MQL` and whose `hs_lead_status` is not `Unqualified`. The skill's file `reference/gotchas.md` lists customer contamination among its edge cases. For Tomás, any client recorded as `Customer` or `Evangelist` stays off the ranked list.